"Unofficial, not recommended" is the label that the Claude for Manufacturing plugin's `onboarding` skill assigns to third-party and community MCP servers. In the skill's Connector options step, Claude may search for a vendor-published MCP server and come across one of these instead. The step tells Claude to report such a server by name with that label attached. The stated reason for naming it is "so nobody installs it thinking it was checked".